**Splitting one project list into classic and new**

A report that counts classic claude.ai projects apart from those in the new projects experience needs only one listing. The Claude Compliance API, available to Claude Enterprise organizations, puts chat-bundling classic projects and the newer single-conversation projects together, with identical fields on each. Sorting them comes down to one boolean on every project: `true` goes in the new-experience group and `false` in the classic group. That boolean is `is_coordinated`.